`ANTHROPIC_API_KEY` is an environment variable that supplies an API key to a Claude API client, so the key never has to be written into application code. Setting it is one standard remedy when calls fail with HTTP 401 `authentication_error`.

```bash
export ANTHROPIC_API_KEY="<your key>"
```

The alternative remedy uses the `ant` command-line tool: run `ant auth login`, then create the SDK client with an empty constructor. Either route is enough to give the client a credential.